The only backend developer at a logistics startup has an agent prototype that works on his laptop. He wants real users on it, but he doesn't want to spend months building the machinery that isolates its work, signs it in to other systems and runs its tools.

Claude Managed Agents covers that machinery. It is Anthropic's suite of composable APIs for building and deploying production-grade agents at scale. Anthropic lists three things that are handled for the customer: secure sandboxing, authentication and tool execution. A sandbox is the isolated environment where the agent's work happens.

For the developer, those three jobs come with the product, so he builds his agent on the APIs. Anthropic's post of September 28, 2026 said that Managed Agents was available as of that day.